Compaction works on the server side of the Claude API. As a conversation nears the context window limit, its earlier context is summarized, and the summary takes the form of a compaction block. The pattern applies inside one session and does not persist state across sessions. One warning goes with it: the way the application handles `response.content` is critical whenever compaction is in use.